**Reply to a new teammate: setting up Claude from Ruby on Google Cloud or Microsoft Foundry**

You asked why the Anthropic Ruby SDK seems to have two Google clients and how Foundry compares. Start by finding out who manages the offering that our account uses.

If it is Claude Models on Google Cloud (Google managed), write `Anthropic::VertexClient`. If it is Claude Models on Google Cloud (Anthropic managed), write `Anthropic::GoogleCloudClient`, and keep in mind that this client is in beta. Install `googleauth` in either case, because both classes need it.

The beta class is included in the main `anthropic` gem, and it has to learn its workspace ID. You can hand the ID over in code:

```ruby
client = Anthropic::GoogleCloudClient.new(workspace_id: "your-workspace-id")
```

You can instead leave the argument out and set `ANTHROPIC_GOOGLE_CLOUD_WORKSPACE_ID` in the environment.

Microsoft Foundry has a single class, `Anthropic::FoundryClient`, which is also part of the main `anthropic` gem. It is configured with a resource and a credential rather than a workspace ID:

```ruby
client = Anthropic::FoundryClient.new(
  resource: "your-resource",
  api_key: "your-api-key"
)
```

For Microsoft Entra ID, pass `azure_ad_token_provider:` in the place of `api_key:` and keep `resource:`. When you would rather not pass constructor arguments, set the pair `ANTHROPIC_FOUNDRY_RESOURCE` and `ANTHROPIC_FOUNDRY_API_KEY`.

So the order of questions is short: which cloud, who manages the models if the cloud is Google, and whether the settings arrive as arguments or as environment variables.